**Where do I pass `url_policy` on the Claude computer toolset? And do I need to enable each tool by hand?**

You don't pass it anywhere. `BetaAbstractComputerToolset20260801`, the beta computer use class in the Claude Python and TypeScript SDKs, has no URL policy, no file policy, and no state report. Those three belong to the browser toolset only.

The options it takes are `configs`, `confirm`, and `tool_configs` (`toolConfigs` in TypeScript), passed the same way as for the browser class.

Manual enabling isn't needed. Each tool your subclass implements is on by default, and each tool it leaves out goes to the API as disabled. One condition applies: implementing `type`, `key`, or `hold_key` requires a `confirm` callable, unless you turn those tools off with `configs`.